A marina's berth-booking system, written in C#, compares each session's `Status` to a string. One afternoon an administrator pauses the booking agent, and two things break together: the comparison meets a value of an unexpected shape, and boat owners' new messages come back with `400` errors.

Both effects follow from pausing an agent on a self-hosted Claude Managed Agents server. While the agent is paused, the status of its open sessions is an object instead of a string. The field is `Status` in C# and Go and `status` elsewhere. During the pause, new sessions, messages, and tool confirmations all return a `400` error. The booking system's status handling needs to accept either type, and it should expect those three kinds of request to fail for as long as the agent is paused.